**Q: Quick sanity test to prove my bash tool session really holds state between Claude's commands?**

Run these three as separate commands in the same session (shown as a Python list):

```python
commands = [
    "cd /tmp",
    "echo 'Hello' > test.txt",
    "cat test.txt",  # The session is still in /tmp
]
```

With a persistent session, `cat test.txt` finds the file, because the working directory set by `cd /tmp` is still in effect. Environment variables carry over between commands in the same way.

That persistence comes from your code. For the Claude API bash tool (`bash_20250124`), session state is client-side: your application keeps one bash process alive across tool calls and is responsible for maintaining it between turns of the conversation.